One Amazon S3 bucket, already activated, linked cleanly to the first workspace of a moving-company quote assistant. A second workspace is refused with `storage_profile_mismatch`, and the developer begins re-checking IAM roles and the encryption key.

The code names a different cause. Under customer-owned storage in Enterprise Frontier Safeguards (EFS, in beta), which keeps a workspace's Sealed Safety Data in your own bucket, the bucket and the workspace must have the same user profile, or neither may have one. If they differ, the Admin API attach request, `POST /v1/organizations/workspaces/{workspace_id}`, fails with `storage_profile_mismatch` in `error.details.error_code`. The error's `message` says what to do, so log it in full and follow it. The failed request changes nothing unless that `message` lists changes that were saved.